A crossword constructor's tool edits older messages in its Claude API conversations, sees no errors and no lost reasoning, and so its author assumes the edits are harmless. After adding the beta header `thinking-binding-controls-2026-08-01`, she finds an entry in the response's `input_transformations` array with type `thinking_mismatch_allowed` and reason `prefix_binding_mismatch`.

The entry means that a thinking block failed the prefix check: what came before the block is no longer what the block recorded. The API did not drop it. Claude read the block unchanged, and the block is billed.

This type shows up under two conditions together: `thinking.block_binding.prefix_mismatch_behavior` is unset, and the request goes to one of the models that let failing blocks through, which only some models do. The request succeeded, but the mismatch is still hers to fix by finding and removing what her code changes.